**I got "Invalid `signature` in `thinking` block" from the Claude API. Will `prefix_mismatch_behavior` fix it?**

Read the rest of the message first. That setting addresses the prefix check error, which continues with "The block is bound to a different conversation" and means content before the thinking block changed.

Several lookalike errors lack that sentence, and setting `prefix_mismatch_behavior` might not clear them:

- A message that ends right after "Invalid `signature` in `thinking` block"
- A message that says "cannot be modified"
- A message about `budget_tokens`
- A message about `temperature` or a prefilled reply

The first two fall under general thinking troubleshooting, the `budget_tokens` one under extended thinking troubleshooting, and the last concerns other request fields. If your message stops after the signature phrase, diagnose it as a different problem.